Claude gives more targeted gift suggestions when it receives specific details about a recipient instead of broad categories. "Really into skincare lately" is a good description. "Just started using retinol and complains about dry winter skin" is a better one. Even small details help Claude move past generic category gifts toward items that show the giver has been paying attention.